**Q: I'll be forwarding policy-diff reports to our GC. What order do things come in, and is there a summary near the top?**

A: There is. The full report from the `policy-diff` skill in claude-for-legal's regulatory-legal plugin opens with a work-product header, which differs by role according to the plugin config. Next come the regulation's name and link, its effective date, and the number of requirements extracted. A "Bottom line" follows, stating how many gaps need action by what date and naming the top 3. Then comes the summary table:

```markdown
| # | Requirement | Policy affected | Gap | Owner |
|---|---|---|---|---|
| 1 | [short] | [policy name or "none"] | None/Partial/Full | [name] |
```

After the table are the detailed diffs, any new policies needed, and a list of no-gap requirements that shows what is already covered.